A tutoring app runs on Claude Haiku 5.5 and places a whole course textbook in every prompt. The developer caches the textbook and notices that some requests are billed at higher rates, although each student's question is short.

Prompt length explains it. Claude Haiku 5.5 on the Claude API is priced by how long the prompt is, and a request whose prompt exceeds 100,000 tokens pays higher prices. That length counts every input token in the request, including cache writes (content being stored in the prompt cache) and cache reads (content retrieved from it).

A cached textbook of 98,000 tokens plus 5,000 tokens of fresh conversation makes a 103,000-token prompt, which is over the line. To stay at the lower prices, the developer keeps the total of cached and uncached input at 100,000 tokens or fewer, for example by including only the relevant chapters.